**Q: Does Claude's compliance log capture admins just *looking* at groups, or only changes?**

Viewing is recorded too. The Claude Compliance API's `GET /v1/compliance/activities` endpoint includes two activities for admins reading RBAC (role-based access control) group information. `group_list_viewed` means an admin viewed the list of RBAC groups. Since that concerns the list as a whole, the object has no `group_id`. `group_member_list_viewed` means an admin viewed the members of one RBAC group, and its `group_id` tells you which group. In each case the `actor` field identifies who looked. You can fetch just these two:

```
GET /v1/compliance/activities?activity_types[]=group_list_viewed&activity_types[]=group_member_list_viewed
```